When two organizations are evaluated on single sign-on by Security posture in claude.ai, the item being evaluated has an identical identifier in both, alongside its display name. Identifiers are shared across every organization. Security posture, which compares Claude settings with Anthropic's recommendations, evaluates a list of such items and gives one result per item. Each of these items, a single recommended setting or practice, is called a control.